A short classification prompt might seem to call for no reasoning at all, yet Claude Opus 5.5, Claude Opus 5.6 and Claude Sonnet 5.6 offer no off switch for thinking, Claude's internal reasoning. The available control on these models is a lower `Effort`, set under `OutputConfig` in the Anthropic Go SDK. A request to them that tries to disable thinking gets a 400 from the Claude API whatever effort it carries. The Go value that triggers the error is the `OfDisabled` union:

```go
Thinking: anthropic.ThinkingConfigParamUnion{OfDisabled: &anthropic.ThinkingConfigDisabledParam{}},
```